Adding a critical reminder to an agent's system prompt is an experimental capability in the TypeScript Agent SDK. You write the reminder as a string, kept apart from the system prompt text in `prompt`, and place it on the `AgentDefinition` object that describes the subagent in code. The field that holds it is named `criticalSystemReminder_EXPERIMENTAL`, and it can be omitted.

```typescript
const agent: AgentDefinition = {
  description: "Use for API refactoring",
  prompt: "You refactor API code.",
  criticalSystemReminder_EXPERIMENTAL: "Keep exported function names unchanged."
};
```